Salesforce in Claude, a plugin built with Salesforce that brings accounts, opportunities, and pipeline into Claude, already had users when Anthropic announced its beta. According to Anthropic's announcement, its customers GitLab, Siemens, and Legora had deployed the plugin to their organizations, and 14,000 Salesforce sellers were using it in their work.